**Inspecting every call in a batch from one Claude Code hook**

A `PostToolBatch` handler can see what each tool in the batch was asked to do and what it returned. Results are the content of each `tool_result` block, so a handler should expect either a serialized string or a content-block array in `tool_response`. Each entry also has `tool_name`, `tool_input` and `tool_use_id`. Alongside the common input fields, the entries arrive in an array named `tool_calls`:

```json
"tool_calls": [
  {
    "tool_name": "Read",
    "tool_input": {"file_path": "/.../ledger/transactions.py"},
    "tool_use_id": "toolu_02...",
    "tool_response": "1\tfrom __future__ import annotations\n2\t..."
  }
]
```